Priya builds a support chatbot for a bike shop and wants it to check real inventory. Her workaround so far is to ask Claude to write "LOOKUP: item name" in its reply, which she catches with a regular expression.

The Claude Messages API (`POST /v1/messages`) has a proper route for this: the optional `tools` body parameter, an array of definitions of tools that the model may use. Once Priya includes `tools` in a request, the response may contain `tool_use` content blocks, each representing the model's use of one of her tools. Her own code runs the inventory lookup with the input that the model generated. She can then send the outcome back in a `tool_result` content block, although returning results is optional. The model is not obliged to call a tool just because `tools` is present.